**Do the new Claude API TLS certificates affect my client?**

*A teammate mentioned that Anthropic's certificates are changing. We pinned the intermediate certificate rather than the leaf, so I figure we're safe. Anything to do?*

Yes, remove that pin. The certificates for `api.anthropic.com`, `platform.claude.com`, and `claude.ai` are changing to P-384 keys, where P-384 is the curve also called `secp384r1`. Both leaf and intermediate certificate pins should be removed. Most clients need no changes, but check now that your client, and any proxy you use, supports P-384. You can test by requesting `https://code.claude.com/docs`, which uses P-384, with the client, proxy, and TLS settings you use for Claude.